**We've always relied on Standard vs. Premium seats to decide who gets which tools in Claude Enterprise. I assume I can keep doing that after the seat change?**

No, that method stops working. Claude Enterprise is moving to single-SKU consumption, meaning one Claude Enterprise seat type replaces Standard and Premium, and seat tiers no longer determine which tools a user can open. Role-based access controls (RBAC) take over that job, and admins manage tool access through them.

Timing matters here. If certain people in your organization shouldn't have tools such as Claude Code or Cowork, Anthropic recommends setting up your RBAC policies before the migration takes place, since the seat tier won't be there to restrict them afterward.